A research director hears that her company is leaving Claude Enterprise and asks whether her six analysts will lose the specially granted model access their work depends on. The company is moving to Claude Desktop on 3P, where inference runs through its own third-party cloud provider.

Restricted models and access programs need their own decision before the pilot. The organization has three options:

1. Turn them on for the cloud account.
2. Keep some Claude Enterprise seats for that work.
3. Stop using them.

If the organization holds an access program grant and wants it on the cloud account, an admin links that account in the Verification Portal and turns on access. This has a lead time, so the schedule should allow for it. A user of each restricted model should also be part of the pilot.